The Code with Claude session "Evaluating and improving Replit Agent at scale" started from a claim about evals, meaning evaluations of AI models: most teams shipping AI products can't build ones that predict how a model will actually perform in production. Michele Catasta, President & Head of AI at Replit, shared how his team closed that gap with ViBench, a public vibe-coding benchmark that scores whether the generated app works.